**Q: Most of my staff have never used an AI tool and are a bit nervous about it. I heard Anthropic has training for nonprofits that costs nothing. Is that right, and would non-technical people cope with it?**

What you heard is right. Anthropic offers courses and tutorials for nonprofits free of charge, and no technical background is required to take them. Their stated aim is to help nonprofit teams feel confident using AI. Free training is one of the parts of Claude for Nonprofits, Anthropic's offering for nonprofit organizations, which also brings together nonprofit pricing, skills and plugins, and a network of partners.